"I can tell the report got sent back, but I can't tell why." That complaint comes from Hannah, an analyst whose team generates market briefs with Claude Managed Agents (beta) and an Outcome, where a grader agent checks the writer agent's work against a rubric.

Both answers are on the `span.outcome_evaluation_end` event, which marks the end of a grading pass. Its `result` field holds the grader's verdict, such as `satisfied` or `needs_revision`, and its `explanation` field holds the feedback text. With the Anthropic Python SDK, her team can print both:

```python
with client.beta.sessions.events.stream(
    session.id, betas=["managed-agents-2026-04-01"]
) as stream:
    for ev in stream:
        if ev.type == "span.outcome_evaluation_end":
            print(ev.result)
            print(ev.explanation)
            if ev.result in {"satisfied", "max_iterations_reached", "failed", "interrupted"}:
                break
```

In the Claude Cookbook's example run, the first `explanation` named the two checklist items that failed and said what each one lacked.